A novelist who also programs has built a local MCP server that should read only her manuscripts folder. She searches for a line in the package description that would fence it in and finds none.

None exists. Manifests for MCPB, the format that bundles a local server with its runtime, have no `permissions` block. There is no manifest-level scoping of filesystem, network or process access, and the server runs with full user privileges. A `directory` setting in `user_config` lets the user pick a folder at install time, but the manifest does not confine the server to it.

Boundaries must be enforced in the tool handlers, the server code that carries out each tool call. The `build-mcpb` skill in the `mcp-server-dev` plugin (GitHub repository anthropics/claude-plugins-official) covers this in its reference file `local-security.md`.